# How to Build the Revenue-by-Product Table in initiating-coverage Task 2

These steps follow the financial modeling workflow (Task 2) of the initiating-coverage skill, part of the equity-research plugin in Anthropic's financial-services repository on GitHub. The product table opens Step 2, Model Revenue, which the workflow calls the most important and most detailed part of the Excel model.

1. **Lay out one block per product category.** A block lists the category's sub-products, then a category total, then the category's share of total revenue, then its year-over-year (YoY) growth. The row labels for the first block are:

```
Product Category A
  Sub-product A1
  Sub-product A2
  Sub-product A3
  Category A Total
  % of Total Rev
  YoY Growth %
```

2. **Repeat the block** for Product Category B and every remaining category.

3. **Close the table.** `Services Revenue` and `Other Revenue` each take a row of their own. Below them come `TOTAL REVENUE` and `Total Revenue Growth %`.

4. **Report three measures for every category:** absolute revenue in $M, percent of total revenue, and YoY growth percent.

5. **Go below the top level.** The skill requires granular sub-categories and says that just 3-5 top-level categories are not enough. The target size for the table is 20-30 rows.

6. **Show mix shift over time,** meaning how each category's share of revenue changes from year to year.

7. **Link all projections to the Assumptions tab.** An earlier note in the same workflow says that assumptions are documented directly in each tab as blue text inputs and not in a separate tab, so the workflow's wording on their location is not uniform.